**Q: My company pays its contractors through Wingspan. Is there anything that lets Claude work with that account?**

Yes. Wingspan has a plugin listed in the Claude marketplace, at claude.com/marketplace/plugins/wingspan. With it, you can ask Claude about the contractors you pay through Wingspan, what you owe them, and what is holding up a payment. The plugin also goes beyond lookups: it lets you onboard contractors and log payments as drafts. For those actions, the listing says you get a preview before anything is written, so you see the change to your Wingspan data before it is made.